**Test plan for a vault webhook handler**

Scope: a handler subscribed to vault and credential webhooks in Claude Managed Agents (beta, header `managed-agents-2026-04-01`). A vault is one end user's collection of credentials. The fixture is a vault with three credentials, one of them of type `mcp_oauth`, which stores OAuth tokens for an MCP server. Rebuild the fixture before each case.

| Case | Action | Events to expect |
| --- | --- | --- |
| 1 | Archive one credential directly | One `vault_credential.archived` |
| 2 | Archive the whole vault | `vault.archived`, plus three `vault_credential.archived` |
| 3 | Delete one credential directly | One `vault_credential.deleted` |
| 4 | Delete the whole vault | `vault.deleted`, plus three `vault_credential.deleted` |
| 5 | Give the `mcp_oauth` credential an expired access token and an invalid refresh token | `vault_credential.refresh_failed` once a refresh is attempted |

Cases 2 and 4 check fan-out. A credential-level event has two possible origins, a direct action or the same action on the parent vault, so the handler must not assume someone touched that credential individually.

Case 5 is not triggered by an API call of yours. Credentials are re-resolved periodically, during sessions and during the vault lifecycle, and for `mcp_oauth` credentials that step refreshes an expired access token. The event fires when the refresh cannot succeed. An invalid refresh token is one cause, and an irrecoverable error from the OAuth server is the other.

Add a variant of cases 1 and 3 with a session running. Periodic re-resolution applies the archival or deletion to that session without a restart, so the test should allow time instead of asserting an immediate effect.

These five events are not the full set of webhooks, so include a case in which the handler receives a type it does not recognize.